`order_by` and `order` control row sequence in Claude Platform's Usage and Cost Analytics API (beta). Rows are ranked by `order_by`, with the largest first. Combined with a `time_bucket_width`, the value `time` produces a time series that begins at the newest bucket; adding `order=asc` starts it at the oldest. This query string asks for hourly rows in chronological order:

```
starting_at=$START&ending_at=$END&time_bucket_width=1h&order_by=time&order=asc
```